# Troubleshooting Claude Artifacts

Artifacts are the documents, decks, designs and other outputs that Claude builds in a window beside the chat. These four problems come from how the feature is meant to work.

**A chart in my doc shows old numbers.**
Claude Docs, the paid-plan experience for living documents, pulls data from connected tools into charts and diagrams as a snapshot. There is no live feed behind the chart. Ask Claude to refresh it when you need the latest figures.

**I can't type into the artifact, comment or change sharing on my phone.**
Those three actions happen on desktop or web. On mobile you can request an artifact in any conversation and open it full screen in the Artifacts tab.

**I can't make a design, deck or doc.**
Claude Design, Claude Slides and Claude Docs are for paid plans and depend on your plan having the design, deck and doc experiences turned on. On Team and Enterprise plans the admin has to turn them on too. Once they are available, they work together within one conversation, so a request like "turn this doc into a deck" or "make a one-pager from this deck" builds one deliverable from another.

**I can't share a link with someone outside my company.**
On Team and Enterprise plans, artifact links stay within the organization by default. The "anyone with the link" option becomes available only after an Owner or Primary Owner turns on External sharing in Organization settings > Artifacts.